A developer at a nonprofit has a public URL that receives Zoom notifications, and she wonders how to tell real ones from forged or re-sent old ones.

The `verifyWebhook` example in the Zoom plugin (anthropics/knowledge-work-plugins) checks both age and signature. The timestamp `ts` comes from the `x-zm-request-timestamp` header, and anything more than 300 seconds from the current time is rejected to reduce replay risk. It then computes HMAC-SHA256 with the secret over `v0:${ts}:${rawBody}`, prefixes the hex digest with `v0=`, and compares that to `sig`, the `x-zm-signature` header.

```ts
const nowSec = Math.floor(Date.now() / 1000);
const tsSec = Number(ts || 0);
if (!Number.isFinite(tsSec) || Math.abs(nowSec - tsSec) > 300) return false;

const msg = `v0:${ts}:${rawBody}`;
const expected = `v0=${crypto.createHmac('sha256', secret).update(msg).digest('hex')}`;
return sig === expected;
```

Signature verification requires the raw request body, which the plugin's Express setup saves as `req.rawBody`.